**What a 500 or 529 does to a scheduled run**

A 500, a 529 or a similar server error from a gateway or provider, arriving before Claude has responded, stopped being final for a run on 2026-11-10. The run is attempted again, until six hours have passed since the first failure. A single refused token renewal likewise ceased to terminate a gateway or identity provider sign-in. Claude Desktop v5.1231.0 made both changes for third-party (3P) deployments, the first of them to scheduled tasks.